To clear out old sandboxes, an operator at an audiobook publisher scaled the `cma-dispatcher` deployment to zero. She is installing the egress gateway for self-hosted Claude Managed Agents on Kubernetes, the proxy that keeps secrets out of sandboxes. The Helm upgrade that turns on the sandboxes' side should start the dispatcher again, but it stops and reports a conflict over `.spec.replicas`.

The recovery has two commands. She scales the dispatcher to one replica herself, then repeats the upgrade without changing it:

```bash
kubectl -n cma scale deployment cma-dispatcher --replicas=1
helm upgrade cma kubernetes/chart --namespace cma -f cma-values.yaml --wait
```

She runs them from the top directory of the installed release's archive. If a tool such as Argo CD manages the deployment, its automated sync stays off until everything runs again and the tool's source matches what she deployed.